**Restriction toggle in Claude Tag and DMs from unconnected members**

Claude Tag's restriction toggle is under **Access** on the **Advanced** tab of **Claude's access > Channels > Slack**. Its label is **Restrict to roles with Claude Tag access** on the Enterprise plan and **Restrict to your organization** on the Team plan, and only an Owner can change it. Turning it on stops Claude from answering DMs from Slack members without a Claude account on your organization's bill. Members without a Claude account in your organization then can't use Claude in channels either.